**Troubleshooting: missing results from the Claude Compliance API `user_preferences` endpoint**

This entry covers `GET /v1/compliance/organizations/{org_uuid}/user_preferences` (beta), which lists each current member's "Instructions for Claude" and Cowork "Global instructions" text.

**The request returns 404.** Check what kind of organization the UUID identifies. The endpoint serves Enterprise organizations only, and every other kind, including Console organizations and those on the Team plan, gets a 404.

**The list has fewer people than the organization.** Members who have set neither value are left out, because `include_unset` defaults to false. Add `include_unset=true` to see every current member, with `null` in place of each unset value.

**A member saved instructions, yet none appear.** Two situations make the API withhold both texts and treat the person as having set neither one:

- The member's personal account was subject to a domain claim, and they either chose to start fresh or let the claim's deadline pass without responding. Text saved after that point is withheld too, so saving the instructions again does not make them visible.
- The member began moving their account's data into an organization before September 1, 2026 (UTC). This holds whether or not the move was completed.

**The `data` array is empty or short, although members have preferences.** The size of a page says nothing about whether the listing is finished. Since the server limits how much work one request performs, it can return a partial or empty page in the middle of the results. Keep requesting with the `next_page` token, and stop only when that field comes back as `null`.